**How do I say "non-blocking" in Go poller options?**

*Porting a Python webhook worker for Claude Managed Agents self-hosted sandboxes to Go. Python has `block_ms=None`. What's the Go spelling, and what do the other options look like?*

Use `param.Null[int64]()` for `BlockMs`. The full poller for draining the work queue is:

```go
poller := environments.NewWorkPoller(ctx, client, environments.WorkPollerOptions{
    EnvironmentID:      environmentID,
    EnvironmentKey:     environmentKey,
    BlockMs:            param.Null[int64](),
    ReclaimOlderThanMs: param.NewOpt[int64](2000),
    Drain:              true,
    AutoStop:           param.NewOpt(false),
})
```

`Drain: true` ends polling when the queue is empty, `ReclaimOlderThanMs` re-claims items leased to a dead worker, and `AutoStop` is false because `HandleItem` force-stops each item itself. Run this in a goroutine off `context.Background()` instead of inside the HTTP handler, since a session run outlives the webhook delivery timeout. Keep the process alive until the drain finishes.